**Why a shared Claude doc opens without its charts or comments**

A reader who follows a link to a Claude Docs doc without signing in won't see its charts, diagrams, comments, or certain other parts. Opening a doc with no Claude account works for most docs made after the cutoff of 4 PM PT on December 14, 2026, and docs older than that ask for sign-in. In either case the link allows viewing only. The setting that grants this kind of access, where plan and organization settings permit it, is called "Anyone with the link."